To authenticate a call made to the Claude API over raw HTTP, a developer places the API key in a request header, and that header is named `x-api-key`. When the key is stored in the shell variable `ANTHROPIC_API_KEY`, the cURL argument is `-H "x-api-key: $ANTHROPIC_API_KEY"`. It sits beside the required `Content-Type` and `anthropic-version` headers:

```bash
curl https://api.anthropic.com/v1/messages \
  -H "x-api-key: $ANTHROPIC_API_KEY" \
  -H "Content-Type: application/json" \
  -H "anthropic-version: 2026-10-21" \
  -d '{
    "model": "claude-opus-5-6",
    "max_tokens": 16000,
    "messages": [{"role": "user", "content": "What is the capital of France?"}]
  }'
```